A teacher preparing handouts on open software wants to print a well-known license for her class and shorten a few long paragraphs to fit the page. She found the text in `THIRD_PARTY_NOTICES.md` of the GitHub repository anthropics/skills, where it is reproduced for FFmpeg 7.0.2.

The document is the GNU General Public License, Version 3, dated 29 June 2007, Copyright © 2007 Free Software Foundation, Inc. Its preamble describes it as "a free, copyleft license for software and other kinds of works." Near the top it answers her question directly: "Everyone is permitted to copy and distribute verbatim copies of this license document, but changing it is not allowed."

Printing and handing out word-for-word copies is therefore permitted. Rewriting or trimming the license document itself is a change, and the license does not allow that.